**Path parameter `message_batch_id`**

`message_batch_id` is the single path parameter of the Claude API's Retrieve a Message Batch endpoint in the beta reference. Its type is string, and its value is the ID of the Message Batch to look up. An ID looks like `msgbatch_013Zva2CMHLNnXjNJJKqJ2EF`, and it takes the place of the placeholder in `/v1/messages/batches/{message_batch_id}`:

```
GET /v1/messages/batches/msgbatch_013Zva2CMHLNnXjNJJKqJ2EF
```